For a startup team that wants AWS architecture guidance from within its coding assistant, the Claude marketplace on claude.com lists a plugin aimed at that need. The listing describes the plugin as placing an AWS Startups Solutions Architect in the user's coding assistant. That plugin is called AWS Startup Advisor, and the description is the listing's own claim about it.